A C++ developer building a Zoom note-taking bot is unsure at what moment to begin capturing media, and how to stop cleanly when recording is not allowed. The meeting-bots guide in the Zoom plugin (anthropics/knowledge-work-plugins) shows a Meeting SDK pattern that waits and checks first:

```cpp
void onMeetingStatusChanged(MeetingStatus status, int iResult) {
    if (status != MEETING_STATUS_INMEETING) return;

    auto* recordCtrl = m_meetingService->GetMeetingRecordingController();
    if (!recordCtrl) {
        throw std::runtime_error("recording_controller_unavailable");
    }

    if (recordCtrl->CanStartRawRecording() != SDKERR_SUCCESS) {
        throw std::runtime_error("raw_recording_not_permitted");
    }

    SDKError err = recordCtrl->StartRawRecording();
    if (err != SDKERR_SUCCESS) {
        throw std::runtime_error("start_raw_recording_failed");
    }
    // audio and video subscriptions follow
}
```

The handler ignores every status except `MEETING_STATUS_INMEETING`. It then fetches the recording controller, confirms that `CanStartRawRecording()` returns `SDKERR_SUCCESS`, and only after that calls `StartRawRecording()`. Each failure throws its own error, so she can tell a missing controller from recording that is not permitted or a start that failed.